**Filling gaps in a stop reason switch**

A branch over the reasons a Messages API response can end, such as one that already checks for `stop_reason: "max_tokens"`, needs two more cases when its code moves from Claude Haiku 3 or Claude Haiku 3.5 to Claude Haiku 5.5. This Python sketch, where `stop_reason` holds the value read from the response, shows the two values to cover, `refusal` and `model_context_window_exceeded`:

```python
if stop_reason == "refusal":
    ...  # application-specific handling
elif stop_reason == "model_context_window_exceeded":
    ...  # application-specific handling
```